**Our frontend and backend live in separate GitHub repos. I assumed a Claude Managed Agents session takes only one repo, so do I need two sessions?**

No, one session can hold both. Claude Managed Agents supports multiple repositories per session: you list one `github_repository` entry for each repo in the `resources` array of `sessions.create()`. Each entry carries its own `url` and `authorization_token`, which is a GitHub Personal Access Token with access to that repository. Here is the Python SDK version:

```python
import os

session = client.beta.sessions.create(
    agent=agent.id,
    environment_id=env_id,
    resources=[
        {
            "type": "github_repository",
            "url": "https://github.com/owner/frontend",
            "authorization_token": os.environ["GITHUB_TOKEN"],
        },
        {
            "type": "github_repository",
            "url": "https://github.com/owner/backend",
            "authorization_token": os.environ["GITHUB_TOKEN"],
        },
    ],
)
```